A warehouse operations team runs its agent's sandbox on its own servers. The developer wants to supply saved shift notes, a spreadsheet and a code repository at session start. On a self-hosted Claude Managed Agents environment, only the notes can go through the session's `resources[]` array. They belong in a memory store (public beta), a collection of text documents that persists across sessions, and `memory_store` is the only resource type these environments accept. That rules out `file` and `github_repository` entries. The attachment looks the same as for a cloud session, here in the Python SDK:

```python
session = client.beta.sessions.create(
    agent=agent.id,
    environment_id=environment.id,
    resources=[{"type": "memory_store", "memory_store_id": store.id}],
)
```

Self-hosted environments on Claude Platform on AWS or Claude Models on Google Cloud (Anthropic managed) do not offer memory stores.